The SHA-256 hash inside a `sha256:<hash>:<path>` reference in a `tool_use` block's `input` lets you confirm text that Claude sent to a connector through a file. In a Claude Enterprise Compliance API transcript, take an untruncated entry from the tool result, hash the UTF-8 text after its first line with SHA-256, and compare the two values. The check matters because a tool can return text resembling an entry. Saved connector result text has no hash to check.